**Rating and mitigating vendor risks**

Each vendor risk gets two ratings and one countermeasure. How likely it is and how much impact it would have are both scored High, Med or Low, and a mitigation is written beside them. That format comes from the risk table in the report template of `/vendor-review`, the vendor evaluation skill in the Operations plugin that Anthropic keeps in its anthropics/knowledge-work-plugins repository. A single row has this shape:

```markdown
| [Risk] | High/Med/Low | High/Med/Low | [Mitigation] |
```